**One of my Claude Code subagents is configured for a model our admins excluded. Will the request fail, and would I even notice?**

It won't fail. When the `availableModels` allowlist blocks a subagent's or agent team teammate's model override, Claude Code runs it on a fallback model. Whether you hear about it varies: in interactive sessions you get a warning when a top-level subagent's model is substituted, but a teammate's fallback goes unreported.

Family aliases such as `opus` are handled differently on the Anthropic API and Claude Platform on AWS. There, a blocked alias moves to the newest version of its family that the list permits, provided one exists. Before v2.1.222, an alias fell back like any other blocked value on every provider.